**Switching a tunnel route from `http://` to `https://`**

Changing a value in `routes` to something like `https://10.0.3.4:8443` adds a requirement in MCP tunnels on Claude Platform (research preview): the proxy needs a trust anchor for the certificate that the upstream server presents, and the defaults provide none. A CA bundle of your choosing is supplied through `upstream.tls.ca_file`, which is unset by default. The system CA bundle is trusted once `upstream.tls.include_system_cas` is changed from its default of `false`. One of the two fields is the minimum, and both may be set.